**Case study: sorting five access requests in a Claude Console organization**

An IT lead receives five requests in one morning. Claude Console has five organization-level roles, and each request maps to one of them.

| Request | Role | What the role allows |
| --- | --- | --- |
| A writer wants to try prompts | `user` | Playground |
| An engineer wants Claude Code | `claude_code_user` | Playground and Claude Code |
| A backend lead handles API keys | `developer` | Playground and managing API keys |
| A finance analyst updates billing | `billing` | Playground and managing billing details |
| An operations engineer automates membership changes | `admin` | All of the above, plus managing users |

The fifth request takes the most thought. No role except `admin` manages users. The same role is the requirement for provisioning a Console Admin API key, and a user needs it to obtain an access token with the `org:admin` scope.

The operations engineer asks which credential to use with the Admin API, the programmatic interface for managing the organization. It accepts three: the Console Admin API key, the `org:admin` access token, and a personal or service account key scoped to the organization. Her plan includes inviting new hires. Inviting a member is a sensitive action, and a Console organization accepts only the access token for sensitive actions by default. She also expects to manage service accounts. Those endpoints, along with the ones for federation issuers and federation rules, accept the token exclusively. The lead tells her to build on the token.

A sister company on Claude Enterprise asks to copy the table. It wouldn't apply there, because Enterprise organizations have different roles, including owners and a primary owner.